`AuthToken` set in code makes an Anthropic C# SDK v13 client skip every credential environment variable and every profile on disk, and so does `ApiKey` or `ClientOptions.Credentials`. The SDK, which uses Claude API version `2026-10-21`, extends the same logic to named profiles:

```csharp
AnthropicCredentials.Resolve(profile: "name")
```

This call now returns the named profile's credentials when `ANTHROPIC_API_KEY` or `ANTHROPIC_AUTH_TOKEN` is set.